**Decision guide: a job that calls Claude and the hardening check in anthropics/claude-agent-sdk-typescript**

This guide follows the CLAUDE.md of anthropics/claude-agent-sdk-typescript for a GitHub Actions job that calls Claude. The automated check is `.github/workflows/workflow-hardening.yml`, and its exemption tables are in `.github/scripts/check_workflow_hardening.py`.

**Can the check see the job?** It can if the job runs the Claude Code action or mentions `ANTHROPIC_FEDERATION_RULE_ID`. For such a job, the check fails when the egress-firewall runner protection or the auto permission mode protection is broken. A job that calls Claude in any other way is invisible to it, so new workflows need a manual review too.

**Can the job use the egress-firewall runner?** That runner is selected with `runs-on: ubuntu-24.04-firewall`. GitHub hosts it, and it filters the traffic that the job sends out. If the job can run there, it stays there, because CLAUDE.md says not to move a job that calls Claude to a different runner. If it cannot, add the job and the reason to the matching exemption table.

**Can the job use auto permission mode?** This means passing `--permission-mode auto` in `claude_args`. If the job cannot meet this protection, record it, again with the reason, in the matching exemption table. One condition comes with this exemption: a job in `EXEMPT_FROM_AUTO_MODE` must set no permission mode at all.

**Is skipping or loosening the check an option?** It is not. CLAUDE.md says: "Do not skip or weaken the check." A documented exemption is the route it provides for a job that cannot comply.